`onLiveTranscriptionStatus` is the first of four live transcription callbacks in `IZoomVideoSDKDelegate`, the C++ event interface of the Zoom Video SDK for Windows. Two others, `onOriginalLanguageMsgReceived` and `onLiveTranscriptionMsgInfoReceived`, each take an `ILiveTranscriptionMessageInfo* messageInfo`. The last, `onLiveTranscriptionMsgError`, receives two `ILiveTranscriptionLanguage*` pointers, one for the spoken language and one for the transcript language. The Windows API reference in the partner-built Zoom plugin of Anthropic's knowledge-work-plugins repository declares them this way.

```cpp
virtual void onLiveTranscriptionStatus(ZoomVideoSDKLiveTranscriptionStatus status) = 0;
virtual void onOriginalLanguageMsgReceived(ILiveTranscriptionMessageInfo* messageInfo) = 0;
virtual void onLiveTranscriptionMsgInfoReceived(ILiveTranscriptionMessageInfo* messageInfo) = 0;
virtual void onLiveTranscriptionMsgError(ILiveTranscriptionLanguage* spokenLanguage,
                                        ILiveTranscriptionLanguage* transcriptLanguage) = 0;
```